As the default inference provider for self-hosted Claude Managed Agents, the Claude API receives your server's model calls until you configure a different provider. Each call takes the conversation so far out of your network, and that conversation includes tool inputs and tool results. The alternatives are Amazon Bedrock, Claude Models on Google Cloud (Google managed), Microsoft Foundry, and your own model gateway. With one of them configured, the same conversation content goes to that provider.